**Entry types for `--dangerously-load-development-channels`**

The Claude Code flag `--dangerously-load-development-channels` loads custom channels (MCP servers that push events into a session) that are missing from the research preview allowlist. It takes entries in two forms. A `plugin:` entry names a plugin you're developing together with its marketplace. A `server:` entry names a bare server from `.mcp.json` that has no plugin wrapper yet.

```bash
# A plugin under development
claude --dangerously-load-development-channels plugin:yourplugin@yourmarketplace

# A bare .mcp.json server
claude --dangerously-load-development-channels server:webhook
```